# Briefing: From Root Cause to Follow-Up Work with Rootly in Claude

**What the plugin is.** The Rootly plugin, listed at claude.com/marketplace/plugins/rootly, offers incident management across the whole lifecycle from inside the IDE. Its coverage spans deploy safety, incident response, on-call management and retrospectives. In the listing's words, it lets teams "Prevent incidents before deploy, respond in real-time, and learn from post-mortems -- powered by Rootly."

**Going past the first response.** An initial response brief is only a starting point for a production incident. The `incident-investigator` component is built for what comes beyond it. As a deep production-incident investigator, it gathers evidence, analyzes the root cause and plans remediation.

**Keeping track of what remains to be done.** Follow-ups can be captured with `action`, which manages incident action items from the terminal. An action item is created on an incident with the subcommand `add <incident> "<summary>"`, where the first argument identifies the incident and the quoted summary describes the task. The other subcommand, `list`, is the default and displays the user's open action items. An engineer who finishes an investigation could add each remediation step this way and later check the outstanding ones with `list`.

**Components tied to moments in a session.** Two further entries in the plugin are described by their timing. `PreToolUse` runs ahead of a tool call, while `SessionStart` runs at the start of a session.